**Q: How does adding a workspace to a telemetry destination look on Google Cloud (Anthropic managed)? What URL and auth?**

On Google Cloud (Anthropic managed), the beta Claude API endpoint Add a Telemetry Destination Workspace is reached through `claude.googleapis.com`, and you authenticate with an access token from gcloud:

```bash
curl https://claude.googleapis.com/v1/projects/$ANTHROPIC_GOOGLE_CLOUD_PROJECT/locations/global/claudeOrganization/invoke/v1/organizations/telemetry_destinations/$DESTINATION_ID/workspaces/$WORKSPACE_ID \
    -X POST \
    -H 'Content-Length: 0' \
    -H 'anthropic-version: 2026-10-21' \
    -H "Authorization: Bearer $(gcloud auth application-default print-access-token)"
```

The URL begins with your project, then `locations/global/claudeOrganization/invoke`, followed by the endpoint path with the destination ID (`tdst_...`) and workspace ID (`wrkspc_...`). The POST has no body, and `gcloud auth application-default print-access-token` supplies the Bearer token.